`/lovable:iterate` is the Lovable plugin's command for changing a Lovable project that already exists. Run from Claude Code, it sends a change request to the project and then shows unified diffs, a text format listing added and removed lines, so the user can review what changed. From there the user may continue refining the project or publish it. The example given in the plugin's marketplace listing is "add dark mode to my project".